**What happens to my agent's turn if the advisor call fails or I cancel it?**

*Planning error handling for Claude Managed Agents. If an advisor consultation errors out, does the whole turn die? And can I drop just the consultation?*

The turn survives in both cases. In Managed Agents (beta), each consultation with the advisor, a model the primary thread asks for guidance mid-turn, runs in its own thread named `anthropic.advisor`. A failed consultation never fails the agent's turn; the agent gets a generic notice and continues. To abandon a consultation deliberately, send a `user.interrupt` event that carries the advisor thread's `session_thread_id`. The outcome matches the failure case: a generic notice, and the agent goes on. Do include that ID, because a session-level interrupt halts every thread.